**Five enum shapes under one MCP definition**

Whether a user picks one value or several, and whether each value has a display title, gives four enum shapes for elicitation in the Model Context Protocol (MCP): `UntitledSingleSelectEnumSchema`, `UntitledMultiSelectEnumSchema`, `TitledSingleSelectEnumSchema` and `TitledMultiSelectEnumSchema`. Backwards compatibility adds a fifth, `LegacyEnumSchema`. The meta-schema proposed in SEP-1330 (created 2025-08-11) joins all five with `oneOf`, each through a reference such as `{ "$ref": "#/definitions/LegacyEnumSchema" }`, and names the result `EnumSchema`. This describes the design as accepted, and the current specification remains the authority.